**Worked example: sorting a developer's credentials under Claude Code's Bash sandbox**

A developer on macOS runs Claude Code v2.1.341 in a terminal with Bash sandboxing on, the feature that limits the shell commands Claude runs. She wants to know which of her credentials a sandboxed command can read.

The starting rule is that such a command reads most files she can read herself. The exception is a default list of hidden credential locations, which applies on macOS, Linux, and WSL2, covers self-hosted runners too, and requires v2.1.341 or later. Some Claude Desktop sessions leave these locations readable.

| Credential | Result by default |
| :- | :- |
| SSH, `~/.ssh` | Hidden, except `known_hosts`, `allowed_signers`, and up to 100 `*.pub` files |
| AWS, `~/.aws` | Hidden |
| Google Cloud, `~/.config/gcloud` | Hidden |
| Azure, `~/.azure` | Hidden |
| Okta, `~/.okta` | Hidden |
| Vault, `~/.vault-token` | Hidden |
| Terraform, `~/.terraform.d/credentials.tfrc.json` and `~/.terraformrc` | Hidden |
| GnuPG, `~/.gnupg` | Hidden |
| Claude Code's sign-in token files | Hidden |
| npm, `~/.npmrc` | Readable |
| Kubernetes, `~/.kube/config` | Readable |
| GitHub CLI, Git over HTTPS, Docker | Readable |

The readable credentials stay that way because everyday commands use them.

Several other things she owns fall outside the list altogether: environment variables, the macOS Keychain, API keys saved in `~/.claude.json`, and credentials kept in any other location. A colleague on WSL2 would add the credentials in his Windows profile to that uncovered group. If she wants another file or an environment variable protected, she has to add her own entry for it.